**An older tutorial caps reasoning with `budget_tokens`. It's only deprecated, so can I keep using it on Claude Sonnet 5 for now?**

**Answer:** No. The tutorial is showing manual extended thinking, which is requested like this:

```text
thinking: {type: "enabled", budget_tokens: N}
```

That form was deprecated on Claude Sonnet 4.6, and on Claude Sonnet 5 it is removed. Sending it to Claude Sonnet 5 returns a 400 error. The replacement is adaptive thinking combined with the effort parameter. Adaptive thinking is already the default on Claude Sonnet 5, so a request with no `thinking` field gets it. Effort, which defaults to `high`, then tunes intelligence against token spend.